Which combinations of Claude model and platform are excluded from direct prompting? None are listed. A single "Available" status covers all models across the seven supported platforms, namely the Claude API, three AWS offerings (Amazon Bedrock, Amazon Bedrock (bedrock-runtime), Claude Platform on AWS), the Anthropic managed and Google managed versions of Claude Models on Google Cloud, and Microsoft Foundry. This uniform, all-model status belongs to the Messages API, the interface that handles standard requests for Claude responses.